# Worked example: debugging without leaving the editor

Maya is writing code on a Mac with Claude Desktop running in the background. She has enabled quick entry, the feature that gives instant access to Claude from any app for chats, screenshots, window sharing and voice dictation, and she has kept its default shortcut.

**A plain question.** While still in her editor, Maya double-taps the Option key. A text box appears. She types a question about how a sorting function should treat ties and presses Enter, though clicking the arrow icon would work equally well. The message opens a new chat, and she has not switched away from her code.

**An error message.** Her test run then prints an error. She double-taps Option again, and the "Drag to take a screenshot" prompt shows up next to her cursor. Clicking and dragging over the lines of the error captures them, and the screenshot is attached to her message to Claude. She writes "What is causing this?" and sends it.

**A whole window.** The error alone may not give enough context, so for her next message she shares more. After opening quick entry, she clicks her editor's window instead of dragging. The window's contents are attached. She adds a note saying which function she changed last and sends the message.

**Recent conversations.** Later she wants to see what she has been asking about. In the quick entry box she clicks "New chat," which lists her five most recent conversations.

Both the screenshot and the shared window required the macOS Screen recording permission.